**Rep support in an eval runner**

Rep support means that the runner of a Claude API eval can execute each case several times, each trial being one rep. It is required because one rep yields only a point estimate with no error bar. Multiple reps expose the run-to-run spread, and reported numbers must carry intervals. When two variants, such as two prompts or two configurations, differ by less than that spread, the difference is not meaningful.